A developer building a coding tutor notices that some student questions come back declined, so she has written a loop that catches the refusal and sends the question to a second model. Students wait through two round trips from her server, and the loop is one more thing to maintain.

Server-side fallback, a beta feature of the Claude API's Messages API, replaces that loop. It retries a refused request on another model inside the same API call. The student gets an answer in one round trip, the tutor's code contains no retry, and the response names the model that answered. In the Python SDK:

```python
client = anthropic.Anthropic()

response = client.beta.messages.create(
    model="claude-opus-5-6",
    max_tokens=1024,
    fallbacks="default",
    messages=[
        {
            "role": "user",
            "content": "How do I prevent buffer overflows in C?",
        }
    ],
    betas=["server-side-fallback-2026-07-01"],
)
print(response.model)
```